**Q: I'm new to this plugin. Once there's material in an investigation log, can I just ask questions about it, or is there a special command?**

Either works. The internal-investigation skill in the employment-legal plugin of Anthropic's claude-for-legal repository has a "Query the log" mode (Mode 3). It is triggered by `/employment-legal:investigation-query` or by any question phrased against the investigation, such as "what documents corroborate" or "what do we still need". The skill tells Claude to read the full log before answering. Five query types are covered: factual (what someone said), conflict (where accounts disagree), coverage (what remains to gather), strength (the strongest evidence on each issue), and Upjohn (whether Upjohn warnings before interviews have been documented).